**Recognizing an ended customer link from an API refusal**

An app that goes on charging requests to a customer whose link is gone will be turned away by the Claude API. In Claude Platform OAuth (beta), the end of a connection disables its tokens, although an access token issued under the deprecated `org:billing_attribution` scope might remain usable up to its expiry. The error to handle for those refused customer-billed requests is `user_profile_billing_not_authorized`.